**Using the Anthropic Python SDK against Amazon Bedrock. What identifiers go on a request for a customer who isn't on EFS?**

Send only the end customer's user profile ID. A customer without Enterprise Frontier Safeguards (EFS) needs no Bedrock project, so leave out the `X-Amzn-Bedrock-ProjectIdentifier` header:

```python
from anthropic import AnthropicBedrock

client = AnthropicBedrock(aws_region="us-east-1")

message = client.messages.create(
    model="us.anthropic.claude-fable-5-2",
    max_tokens=128,
    messages=[{"role": "user", "content": "Hello"}],
    user_profile_id="uprof_011CZkZCu8hGbp5mYRQgUmz9",
)

print(message.content)
```

If such a request is retained, Amazon stores and reviews it. This example calls a Claude Fable model, and Claude Fable models and Claude Opus 5.6 require your account's retention mode to be `aws_review` in each Region you use. Keep the project ID on requests for EFS customers, because a request naming no project can be served without EFS and with no error.